**Reusing existing AWS resources when deploying the demo stack**

To reuse a VPC rather than have a new one created, which is the default behavior, a deployer sets `vpcId`. An existing IAM role for AWS Bedrock AgentCore is given through `agentCoreRoleName`, and an existing IAM user for GitHub Actions through `githubActionsUserName`; both lack a default value. Log group config needs the AgentCore runtime ID, which goes in `agentRuntimeId` in place of the placeholder `YOUR_AGENT_RUNTIME_ID`. Each is a context variable (`--context key=value`) of the CDK stack in `anthropics/riv2025-long-horizon-coding-agent-demo`, the unmaintained AWS re:Invent 2025 demo.